**Q: A mod put a strip of buttons above my Claude Code prompt and it's eating screen space. Can I shrink it? And how do I get to those buttons from the keyboard?**

That strip is the band above the prompt, where mods draw buttons, input fields and selects. Press Ctrl+X Ctrl+A to collapse it to a one-row hint, and press the same keys again to expand it. The action behind that shortcut is `abovePrompt:toggle`.

To reach the controls, press Ctrl+X Tab, which runs `abovePrompt:focus`. It moves keyboard focus into the band first, then on to each open pane, and from the last pane back to the prompt. Both actions apply in the `Chat` keybinding context if you want to rebind them.